The flyer for a community theater's spring show is nearly right, but the date sits slightly off center and the photo is too large. Malik, the volunteer making it, wants to fix those two things by hand.

Claude Design's new editor lets him do that on the canvas. Anthropic describes it as giving direct, fine-grained control over every element of a design. Its layout controls let users drag, resize, and align elements, so Malik can resize the photo, drag the date into place, and align it with the rest of the text.

Anthropic presented the editor as part of making Claude Design steadier for daily work, and said that hundreds of stability fixes make the editor hold up under real use.